An enablement lead wants to find the colleagues who use each Claude skill so that they can mentor others. His script currently makes one filtered request per employee. The `group_by[]` parameter of the Claude API's beta Get Skill Usage endpoint gives that breakdown in a single query:

```
GET /v1/organizations/analytics/skills?date=2026-03-24&group_by[]=user_id
```

Three dimensions are supported: `user_id` for a per-member breakdown, `rbac_group_id` for RBAC (role-based access control) groups, and `product` for product surfaces. An unsupported dimension returns 400, and the parameter takes at most 100 entries. Grouped rows carry the requested dimension values as additional fields, so each row shows which member it describes. They paginate through `next_page` like ungrouped responses. The endpoint needs a Claude Enterprise plan and an API key with the `read:analytics` scope.